A software team at a building firm bundles its estimating plugins for Claude Code into a catalog and, as a nod to the trade, names it `constructor`. When a colleague on Claude Code v2.1.296 runs `claude plugin marketplace add`, the command refuses:

```text
Claude Code reserves this name and cannot register a marketplace under it
```

The name collides with a reserved group for plugin marketplaces. In v2.1.296 or later, `claude plugin marketplace add` refuses a marketplace named after a member that every JavaScript object has. The seven names are `constructor`, `hasOwnProperty`, `isPrototypeOf`, `propertyIsEnumerable`, `toLocaleString`, `toString`, and `valueOf`.

The team edits the `name` key in `marketplace.json`, the file that defines the marketplace, choosing `site-estimating-tools`, and the colleague runs the command again.